**Scope of the Windows profile exclusion check in Anthropic Sandbox Runtime**

The profile exclusion check in Anthropic Sandbox Runtime (srt) on Windows (alpha) refuses session paths that reach a path excluded from the user-profile read grant. It covers `filesystem.allowRead` and write roots alike, meaning `allowWrite` and therefore the working directory. Write roots count because they grant read too and their grant is kept between sessions. A session consequently cannot use the profile directory, `AppData`, or another directory containing an excluded path as its working directory. A narrower one, such as the project's own directory, should be chosen.